**`stream.text_stream`**

`stream.text_stream` is the iterator provided by `client.messages.stream()` in the Python SDK for Claude. It automatically filters out everything except the actual text content of the response. Text is usually what an application needs for displaying a reply to users, which makes `text_stream` simpler than parsing the raw events returned by `client.messages.create` with `stream=True`.

```python
with client.messages.stream(
    model=model,
    max_tokens=1000,
    messages=messages
) as stream:
    for text in stream.text_stream:
        print(text, end="")
```